Three consecutive meetings with no attendance and no agenda items oblige the Leads of the MCP Governance Working Group to bring the Core Maintainers a proposal for a reduced cadence or for retirement. Short of that, having nothing on the agenda does not call off the Model Context Protocol group's monthly working session, which keeps its fixed place on the calendar.